Zoho Show is the name of a plugin in the Claude marketplace, listed at claude.com/marketplace/plugins/zoho-show. Its listing sums up the plugin's job in one line: "Create, edit and manage presentation decks". A user adds the plugin through the "Add to Claude" button on that listing page, which opens in a new tab.